**`stop_reason.type` can't identify an interrupt**

`stop_reason.type` on a `session.status_idle` event explains why a Claude Managed Agents (beta) agent stopped and is waiting for input. It has no separate value for interrupts. A turn ended by `user.interrupt` reports `end_turn`, exactly as a turn does when the agent completes it unaided. The Python loop below therefore exits in either case.

```python
with client.beta.sessions.events.stream(session.id) as stream:
    for event in stream:
        if event.type == "session.status_idle" and (stop_reason := event.stop_reason):
            if stop_reason.type == "end_turn":
                break  # finished or interrupted
```